**The PgBouncer version conflict in self-hosted Claude Managed Agents 0.20.0**

PgBouncer is a connection pooler that sits between the servers and the database. When it runs in transaction mode, the move to release 0.20.0 has a conflict that no single PgBouncer version resolves. Release 0.20.0 needs PgBouncer 1.26 or later in that mode, or agents' sessions can end permanently. The old release, however, can stall behind 1.26 or later. Azure's built-in PgBouncer is affected as well.

The way through is to leave transaction mode before the upgrade. Two preparations apply to both exits. The database and any pool must allow 29 connections for each server on Docker Compose, or 58 for each server on Kubernetes. The switch also belongs in a quiet period, because requests can fail while it happens.

| | Direct connection | Session mode |
| --- | --- | --- |
| What changes | The servers' connection string (`database.url` on Kubernetes) points at the database itself | `pool_mode` becomes `session` |
| Where | Both the old and the new release's files, so that a rollback connects directly too | `pgbouncer.ini` or the provider's settings, including any override for your database or user |
| How it takes effect | Apply it only to the release that is running now | Self-run: stop PgBouncer with `SHUTDOWN` and start it again. Reloaded or provider-managed: restart the servers right away |

After either switch, the operator waits for any restart to finish and then starts a session to confirm that the servers work.

Transaction mode becomes an option again later, under two conditions: the team is sure that it will keep 0.20.0, and PgBouncer is at 1.26 or later.